**The `basis` label on machining figures in Claude for Manufacturing**

The `onboarding` skill of the Claude for Manufacturing plugin requires every setup figure and every tool-change figure in a plant's machining data to carry one of two labels:

```
basis: measured
basis: assumed
```

An estimator's ballpark number is recorded as assumed and never as plant data. The skill gives a past case as its reason: an assumed 0.5-minute tool change once explained a 36% hours gap, and nobody could see that the figure was a guess.